Otter is described in Anthropic's case study as a living knowledge hub for an organization's meetings. The AI Meeting Assistant continuously captures critical context across teams, and it syncs real-time conversation insights to key business systems. Richard Tasker, Otter's Director of Product Management, put it in these words: "Our institutional knowledge, our spoken knowledge, is inside of Otter."